**Q: We trim old tool results between requests, and I hear that costs us Claude's earlier reasoning. Once we stop, can our existing eval tell us whether the change worked?**

It can. On Claude API models with preserved thinking (such as Claude Fable 5.2, Opus 5.5+ and Sonnet 5.5+), each `thinking` block's `signature` records the system prompt, tools and messages before it, so trimming earlier results invalidates later reasoning. When a project has an eval, validate the migration with the three-arm protocol, an A/B/C experiment:

- Arm 1: the current harness, using its existing score.
- Arm 2: the current harness with `drop_block`, which drops invalid blocks.
- Arm 3: the fixed harness with `drop_block`.

All three arms use one frozen set of inputs.